**Q: Beyond calls and numbers, what administrative setup in Zoom Phone can I manage with `phone:master`? I'm thinking of sites, roles and that kind of thing.**

Zoom's classic OAuth scope `phone:master`, for viewing and managing all sub accounts' Zoom Phone information, lists many administrative APIs in the scope reference of the partner-built Zoom plugin in Anthropic's knowledge-work-plugins repository. Phone sites and site settings are covered by APIs such as Create a phone site and Update the site setting. Phone roles include List phone roles and Duplicate a phone role. The scope also has APIs for monitoring groups, common areas, Zoom Rooms under a Zoom Phone license, directories and private directories, external contacts, setting templates and alert settings, for example Create a monitoring group and Add an alert setting.